**Right now I scan Claude's reply for phrases like "I can't help with that" to spot refusals. Is there something sturdier in the Rust SDK?**

There is a structured signal. In the Claude API Rust SDK (in beta), `message.stop_reason` says why the reply ended, and a refusal shows up as `Some(StopReason::Refusal)`. When it does, read `message.stop_details` for the details:

```rust
use anthropic::types::messages::StopReason;

match message.stop_reason {
    Some(StopReason::Refusal) => eprintln!("Refused: {:?}", message.stop_details),
    _ => println!("{}", message.text()),
}
```

The field is an `Option`, which is why the pattern is wrapped in `Some(...)`. If you're keeping a conversation going, don't pass a refused reply to `add_message()`.